**Session-wide token totals in Managed Agents**

A session in Claude Managed Agents (beta) can span many turns, and its token totals accumulate over all of them. The tokens generated over those turns are summed in `usage.output_tokens`, while the tokens consumed as input over the same turns are summed in `usage.input_tokens`. Neither number describes only the latest turn. Both are found on the session object that comes back from `POST /v1/sessions`, where they are marked optional.